New slides that follow a deck's existing look, and charts that can still be edited afterward, both come from Claude in PowerPoint, which is part of the Claude add-in for Microsoft 365. The match in appearance comes from reading the slide master, fonts and color scheme first. Charts arrive as native PowerPoint objects instead of images, and Claude acts on the currently selected slide.